**Q: What do I pay for prompt caching on Claude Haiku 4.5? I thought caching was just a discount.**

The discount is on reads. Writing to the cache costs more than the $1 / MTok (per million tokens) that Claude Haiku 4.5 charges for ordinary input. There are three rates:

| Operation | Claude Haiku 4.5 price |
| :---- | :---- |
| 5-minute cache write | $1.25 / MTok |
| 1-hour cache write | $2 / MTok |
| Cache read | $0.10 / MTok |

For a million tokens, the 5-minute write costs $0.25 more than base input and the 1-hour write costs $1 more, while a read costs $0.90 less. These figures are specific to Claude Haiku 4.5. Cache read pricing differs by model, so don't carry the $0.10 over to another one.